**Q: What values do the matchers take for `ConfigChange`, `InstructionsLoaded` and `DirectoryAdded` hooks in Claude Code?**

Each of these events compares its matcher, the filter that decides when a hook fires, with a different field.

`ConfigChange` filters on the configuration source: `user_settings`, `project_settings`, `local_settings`, `policy_settings` or `skills`. For example, `"matcher": "project_settings"` reacts to that source and skips the other four.

`InstructionsLoaded` filters on the load reason: `session_start`, `nested_traversal`, `path_glob_match`, `include` or `compact`.

`DirectoryAdded` filters on how the directory was added: `slash_command` or `register_repo_root`.

Alternatives can be joined with a pipe, as in `"user_settings|local_settings"` on `ConfigChange`. A hook on any of the three events fires on every occurrence when it has no matcher.